At a weekend makerspace meetup, Aisha gets her prototype talking to Claude for macOS on the first try, with no pairing code and no encryption. Since it already works, she asks whether securing the radio link is worth the effort.

It worked because the Claude desktop app supports both encrypted and unencrypted Hardware Buddy devices. According to the Hardware Buddy BLE protocol reference (REFERENCE.md in anthropics/claude-desktop-buddy), the app connects whether or not the device requests link encryption, so a successful connection says nothing about security.

What travels over the Bluetooth LE link is the reason to care. It carries transcript snippets and tool-call hints, such as the `"hint": "rm -rf /tmp/foo"` in the reference's example permission prompt. On an unencrypted device, anyone in radio range with a cheap nRF dongle can sniff that traffic. The reference's advice is to require LE Secure Connections bonding.